A healthy gain on training cases with a flat held-out set is the symptom of a train slice hand-picked from an eval's worst-scoring cases, which "improve" on re-run by chance alone. Separately, a pass-rate eval with 25 cases and 2 reps is uncertain by roughly ±14 points and lacks the resolution to see a smaller improvement. When auditing an eval for a Claude application, these problems are called a split selected by score and a noise floor larger than the effect sought. Both are high-severity flaws, likely to leave the numbers actively misleading.